**Lead agent in a three-agent split**

The lead agent is the agent that a Claude Managed Agents (beta) multiagent session runs when reading untrusted text is split from acting on it. It holds no built-in tools. Its input is your message plus whatever the other two agents send back, and its output is a task for each of them. The `predefined_agents` list of its `subagents` names those two: the fetcher, which reads the web, and the writer, which changes files or records. The Java and PHP SDKs spell the list `predefinedAgents`, while C# and Go use `PredefinedAgents` within `Subagents`.